**Claude as Chief of Staff for the Book**

Anthropic's guide "The AI Investment Firm" devotes a front-office chapter to portfolio management and deals. The chapter concerns two groups: portfolio managers, and the deal partners who lead transactions at private-markets firms. Both, in the guide's description, work with Claude as a chief of staff for the book or the portfolio, where the book means the set of positions a manager runs. Three duties define the role. Claude ranks the morning's news by exposure, answers questions about positions and portfolio companies, and runs scenarios in the analyst's model. The stated purpose is that sizing and pricing decisions are based on the team's numbers.

The guide breaks this role into five main use cases:

1. Generating a morning brief, ranked by exposure
2. Answering questions about positions and portfolio companies
3. Running what-if scenarios in the analyst's model
4. Checking diligence files for completeness
5. Creating dashboards on demand

The first use case shows what ranking by exposure means in practice. A scheduled task runs overnight and gathers the market updates that affect the book: news, broker commentary, pre-market moves, portfolio-company updates and model changes. It orders them by position size and move, then delivers a one-page brief before the day starts. Delivery goes to whichever channel the team prefers, with email, Slack and a dashboard given as examples.

That ranking carries into the outcome the guide states for the chapter. Portfolio managers and deal partners spend the first hour of the day on the positions and companies at the top of the brief, and scenario questions are answered by Claude in the analyst's model.